**The six steps of the move to `v1beta1`**

The move to Agent Sandbox `v1beta1` takes self-hosted Claude Managed Agents sandboxes on GKE off `v1alpha1` in six ordered steps:

1. Get GKE to serve both APIs.
2. Edit each sandbox values file.
3. Switch each environment.
4. Store every object as `v1beta1`.
5. Record `v1beta1` as the only stored version.
6. Update owner references.

When the sixth step is done, check the migration.